The iOS Simulator pane is a part of Claude Code Desktop that displays your app, running in Apple's iOS Simulator, right beside your conversation with Claude. It streams the screen of the simulated device live. You can use it in two ways: watch as Claude runs and tests the app, or tap through the app yourself while Claude continues its work. The pane is in public beta in Claude Code Desktop on macOS.